**Q: The token number beside Claude Code's spinner dropped back down partway through my work, and sometimes it isn't there at all. What controls that?**

Two events reset the count, which tracks the output of the current turn. It starts over at the beginning of each turn, and it also resets when Claude Code compacts the conversation.

Three situations keep it hidden. Claude Code doesn't show the count until output starts arriving, so it is absent early in a turn. It is also left off when the row is too narrow to fit it, and it stays hidden in screen reader mode. If the number is missing after output has begun, check the width of the row and whether screen reader mode is on.